**Who decides the external tools when Claude for M365 runs through Bedrock, Vertex AI, Foundry, or a gateway**

If your organization connects Claude for Excel, PowerPoint, Word, or Outlook through a third-party platform, your admin sets up the external tools that Claude can reach. Amazon Bedrock, Google Cloud Vertex AI, Microsoft Foundry, and an LLM gateway are examples of such platforms. The admin configures MCP servers, and in this connection mode those MCP servers are what Claude for M365 calls connectors.